# Code review: an external key inventory script

A teammate submitted this shell script, which uses `curl` and `jq` to print the ID of every external key config through the Claude API's List External Keys endpoint, `GET /v1/organizations/external_keys`.

```bash
curl -s "https://api.anthropic.com/v1/organizations/external_keys?limit=500&page=2" \
    -H 'anthropic-version: 2026-10-21' \
    -H "Authorization: Bearer $ANTHROPIC_API_KEY" | jq -r '.[].id'
```

**Comment 1: `limit=500` is out of range.** The page size has a maximum of 100 and a minimum of 1. Leaving `limit` off gives the default of 20.

**Comment 2: `page` is not a page number.** It takes an opaque cursor, which is the `next_page` string copied from the previous response. The first request has no previous response, so it should omit `page`.

**Comment 3: the body is an object, not an array.** It has two fields: `data`, the array of `ExternalKey` objects, and `next_page`, a string or null. The filter should read `.data[].id`.

**Comment 4: one request may not cover everything.** The script has to keep going until `next_page` comes back null, which signals that no results are left.

The revised version addresses all four points:

```bash
url="https://api.anthropic.com/v1/organizations/external_keys?limit=100"
cursor=""
while true; do
  body=$(curl -s "$url${cursor:+&page=$cursor}" \
      -H 'anthropic-version: 2026-10-21' \
      -H "Authorization: Bearer $ANTHROPIC_API_KEY")
  echo "$body" | jq -r '.data[].id'
  cursor=$(echo "$body" | jq -r '.next_page // empty')
  [ -z "$cursor" ] && break
done
```

The loop starts with an empty cursor, appends `&page=` only once a cursor exists, and exits when `jq` turns a null `next_page` into an empty string.